A person who has just tapped "Get Pro plan" in Claude for iOS still has one thing left to do, which is to pay. Following the payment instructions is the fifth and final step of the sign-up. Those instructions take the user through the in-app purchase that finishes subscribing to Claude Pro.